**Ever since I customized the scopes for our gateway login, people keep getting sent back to sign in. I thought Claude Desktop always asked for a refresh token?**

Not when you set the scopes yourself in ID-token mode. In Claude Desktop on third-party (3P), `scopes` in the `inferenceGatewayOidc` object is a space-separated string. Left unset, the browser sign-in requests `openid profile email offline_access`. In ID-token mode (`bearerTokenType` at its default, `id_token`), the app does not add `offline_access` to scopes that you set, so users sign in again each time the token expires. Include it in your list:

```json
"scopes": "openid profile email offline_access"
```

The `inferenceGatewayOidc` key is deprecated in favor of `inferenceIdpOidc`, though it keeps working with no end date set.